**Telling the Claude API which deployment run to return**

Every Managed Agents deployment run, meaning the stored record of one deployment execution, has a unique identifier. To select a run, a caller places that identifier as a string in the URL path, directly after `/v1/deployment_runs/`:

```
https://api.anthropic.com/v1/deployment_runs/$DEPLOYMENT_RUN_ID
```

The beta Get Deployment Run endpoint calls this path parameter `deployment_run_id`, and it takes no other path parameter.